The problem, its trigger, and the fix, all stated in a few sentences: this is how Anthropic describes the clear, concise findings its pull request reviews deliver. The company listed this format under quality, together with its claim that reviews surface more of the bugs that matter. Both points describe Code Review, the Claude Code feature that reached general availability in October 2026.